**Even "what are your opening hours?" gets a thinking block from Claude Sonnet 5 in our chatbot. I assumed the model alone decides that and I'm stuck with it. True?**

You can influence it. On Claude Sonnet 5, adaptive thinking is on by default, and how readily it triggers is steerable through the prompt. Thinking blocks can show up more often than you'd like when the system prompt is large or complex, so check whether that applies to your bot. To reduce them, add guidance along these lines:

```text
Thinking adds latency and should only be used when it will meaningfully improve answer quality, typically for problems that require multistep reasoning. When in doubt, respond directly.
```

Measure performance before and after the change, as you should for any prompt edit.